**I'm new to the Claude SDK for .NET. What's the C# way to read our organization's whole user list when it spans several pages?**

Start with `client.Beta.Organization.Users.List(new() { Limit = 10 })`. That call belongs to the Admin API, the set of Claude Platform endpoints for managing the organization, and the C# SDK has it in releases from August 26, 2026 on. Names are PascalCase, and the parameters go in an object initializer.

With the returned page held in a variable named `page`, call `Paginate()` on it inside an `await foreach`:

```csharp
await foreach (var u in page.Paginate())
{
    // handle one member
}
```

`Paginate()` auto-pages, meaning that it requests each following page as the loop needs it. Each `u` is one organization member, and you don't track cursors by hand.